A music streaming service already traces its playlist backend, but the step that calls Claude shows up as an unexplained gap. One team uses Google Cloud Vertex AI, and another uses Claude Platform on AWS.

OpenTelemetry tracing on Claude Platform comes in two kinds. SDK spans are emitted in the application by the SDKs, and they are in beta on all five platforms: the first-party Claude API, Claude Platform on AWS, Amazon Bedrock, Vertex AI and Microsoft Foundry. Both teams can use them.

API spans are sent to destinations and cover the Messages API and Managed Agents. They are in beta only on the Claude API and Claude Platform on AWS, so the Vertex AI team cannot get them. Destinations are added through the Admin API or the Console. The team on Claude Platform on AWS adds them through Amazon's gateway with SigV4 and IAM, or through the Console.